# Repository conventions: where each resource file goes

Use this layout for Claude API resources managed with `ant apply`, the `ant` CLI command (1.30.0 or later) that creates and updates resources from files.

```text
agents/summarizer.md
environments/cloud.yaml
memory_stores/review-notes.yaml
skills/pr-summary/SKILL.md
vaults/review-team.yaml
```

**General rule.** The content of a resource file is the request body for that kind's create endpoint.

**`agents/`.** Write agents as Markdown. Configuration such as `name: Summarizer` and `model: claude-opus-5-6` goes in the frontmatter, and the system prompt is the body. Location carries meaning here: given `ant apply agents/summarizer.md`, the command infers from the path that the file describes an agent.

**`environments/` and `memory_stores/`.** Use one YAML file per resource. The first line may be a `yaml-language-server` comment pointing to the kind's JSON schema:

```yaml
# yaml-language-server: $schema=https://platform.claude.com/schemas/ant/beta/environment.json
name: review-env
description: Cloud container with limited networking for review sessions.
config:
  type: cloud
  networking:
    type: limited
    allow_package_managers: true
```

For a memory store, the comment uses `https://platform.claude.com/schemas/ant/beta/memory_store.json` instead.

**`skills/`.** A skill is a whole directory, not a single file. Put `SKILL.md` at the directory's root, and the directory is uploaded as one bundle. Placing it under `skills/` is the convention.

**`vaults/`.** Vault files are YAML and accept just two fields, `display_name` and the optional `metadata`. Anyone applying them needs CLI version 1.34.0 or later. Reviewers should reject a vault written as Markdown with explanatory text below the frontmatter: a vault lacks a text field, and `ant apply` refuses such a file.